**Get RBAC Role (Claude API)**

Get RBAC Role is a Claude API endpoint that retrieves one RBAC (role-based access control) Role by its ID. The method is GET, and the role's ID forms the last segment of the path:

```
GET /v1/organizations/rbac_roles/{rbac_role_id}
```

The endpoint belongs to the RBAC Roles API, which only Claude Enterprise organizations can use. A successful request returns an `RBACRole` object that describes the requested role.